**I hit Enter on the gray suggested prompt in Claude Desktop and nothing got sent. Is it broken?**

It's working as designed. In the Code tab of Claude Desktop, the gray text that can appear after Claude replies is only a proposal for your next prompt, and **Enter** won't send it until you've accepted it. The sequence goes like this:

1. Press **Tab** or **Right arrow** to move the suggestion into the prompt box.
2. Change the wording if you'd like.
3. Press **Enter** to send.

If you'd rather say something else, skip all of that and begin typing your own prompt. The suggestion is only visible while the box is empty and has no attached files.